Suppose a classic claude.ai project at a Claude Enterprise organization was upgraded to the new projects experience. Its older sessions, the ones dating from before the upgrade, show up in Compliance API listings as part of the new project until that project is deleted. Being listed there is no assurance that they disappear with it. Such pre-upgrade sessions are one of the kinds of content that the Compliance API's Delete project call can leave in place.